Can files be uploaded once and reused by ID when Claude is accessed through a cloud provider? On Claude Platform on AWS, on Microsoft Foundry (hosted on Anthropic) and on Claude Models on Google Cloud (Anthropic managed), the answer is yes, just as it is on the Claude API itself. The capability is the Files API, which all four list as stable.